**Should my MCP server parse the `oauth-wag+jwt` token itself when an agent from Claude Managed Agents connects? I started adding a separate code path for it.**

You can drop that code path. The JWT with `typ` set to `oauth-wag+jwt` is the workload authorization grant, and Anthropic sends it to your OAuth authorization server's token endpoint. That server verifies the grant and exchanges it for a bearer access token whose audience is the requested `resource`. At the MCP server, you validate that access token exactly as you would validate any other access token. The grant-specific checks, such as issuer, signature and replay, belong at the token endpoint. Workload authorization grants are in beta and available by request.